Claude Cowork can take over recurring work that was never worth building a dedicated tool for, according to Anthropic's Claude Cowork product guide. The guide names four examples of this kind of work: Friday updates, Monday catch-ups, meeting prep and inbox triage. With Claude Cowork reading a user's folders and connected to their apps, the guide says, these tasks happen in the background.